Adaptive thinking is the sole thinking type supported by Claude Fable 5 and Claude Mythos 5. Two further limits apply to both models. The thinking output they return is summarized only, so an application receives a summary of the thinking and nothing fuller. Extended thinking budgets are not available either, which means neither Claude Fable 5 nor Claude Mythos 5 offers a budget of that kind to configure.